To nudge Claude toward fewer agents when it writes dynamic workflows in Claude Code, you can give it a target count. The target is only a suggestion: if your prompt asks for a larger or smaller scale, the prompt wins, and the separate runtime agent caps apply no matter which target is set. This setting is the workflow size guideline, and its `small` value is the one that holds runs to fewer agents.